Midway through a long terminal session, a data engineer turns on a new skill (a packaged workflow for Claude) in her Claude settings, and Claude Code doesn't show it right away. She also worries that something done in the terminal could alter what is stored in her account.

The delay comes from the schedule. Claude Code syncs skills from the Claude account when a session starts and afterward checks for changes about every 10 minutes, so she can wait for the next check or begin a new session. Her account is safe because the sync runs in one direction: it reads from the account and never changes anything there. This applies to Claude Code v2.1.273 or later signed in with the same Claude account; API-key sign-ins and cloud providers such as Amazon Bedrock don't sync.